**Identifier case sensitivity in Snowflake**

Snowflake converts unquoted identifiers to uppercase. As a result, the two unquoted spellings below refer to one object, while the quoted lowercase name refers to a different one:

```
my_table      (unquoted, uppercased)
MY_TABLE      (same object as my_table)
"my_table"    (quoted, lowercase: a different object)
```

The Snowflake SQL API v2 reference in the snowflake-api skill of Anthropic's claude-tag-plugins repository advises that if a table "doesn't exist," quoting is the first thing to check.